A parking-garage assistant lets Claude look up free spaces. The Java developer wrote the lookup as a class inside `GarageBot` and wonders whether the tool's name and parameter list must also be spelled out by hand.

The Anthropic Java SDK can derive both from the class. The class name, converted to snake case, becomes the tool name, and the fields define the parameters:

```java
@JsonClassDescription("Find free spaces on a garage level")
static class FindFreeSpaces {

    @JsonPropertyDescription("The garage level, e.g. P2")
    public String level;
}
```

This yields a tool named `find_free_spaces` with a `level` parameter. The `static` keyword matters: a tool class must be top-level or a `static` nested class. The SDK deserializes tool inputs into instances with Jackson Databind (`com.fasterxml.jackson.databind`), and that library cannot instantiate a non-static inner class.